Anthropic's role in Claude in Microsoft Foundry is that of an independent processor for Microsoft. Customers who use Claude models through Microsoft Foundry are subject to Anthropic's data use terms, published at https://www.anthropic.com/legal. The safety and data commitments that come with the service are Anthropic's own, and Anthropic is the party that provides them to Foundry customers.